**Briefing: what already exists for legal teams using Claude**

*Subject:* Ready-made material and an in-house example, as described in Anthropic's guide "Claude for the legal industry"

**What Anthropic says is available.** The guide describes a Claude ecosystem for legal that serves in-house, law firm, and compliance work. Its parts are connectors, plugins, partner apps that use MCP (the Model Context Protocol), and agent roles that come pre-built.

**Where community work is collected.** Anthropic keeps a public catalog of community-contributed skills, called the Claude skills catalog. According to the guide, it is "useful for finding pre-built legal skills before authoring your own." Two points in that description matter for planning. The skills in the catalog are contributed by the community, and the suggested moment to consult it is before a team writes a skill itself.

**What Anthropic does internally.** Anthropic's own legal team uses Claude in daily practice. A blog article titled "How Anthropic uses Claude for legal work" looks at that use across three areas:

- PIAs (privacy impact assessments)
- Marketing review
- Contract redlining

**How the pieces differ.** The ecosystem description tells a reader which kinds of component exist and which legal settings they cover. The skills catalog is a place to look for pre-built legal skills. The blog article is Anthropic's account of its own lawyers' day-to-day use of Claude.